Which text should a program pass to its next processing step after an agent answers with live previews enabled? In Claude Managed Agents event deltas (beta), the fragments joined so far may be missing the end of the reply, since the stream might shed deltas under load. What is promised is narrower: fragments concatenated in arrival order for a given event ID and content block index match the beginning of that block's final text. The complete and authoritative version is the content of the buffered `agent.message` event.